Two engineers at a language-school franchise disagree about one firewall rule for the link between Claude and their class-booking tools. One insists on naming every destination exactly, and the other wants to avoid touching the rule again.

Both approaches work for the tunnel client in a Claude Enterprise MCP tunnel, the `tunnel-client` component that holds long-lived outbound connections to Anthropic on 443 TCP.

The exact version allows two hostnames:

```
elm.relay.anthropic.com
maple.relay.anthropic.com
```

The wildcard version replaces them with one entry:

```
*.relay.anthropic.com
```

Anthropic gives notice before it adds a hostname. With exact names, someone acts on that notice and updates the firewall. With the wildcard, an added relay hostname needs no firewall change. The wildcard stands in only for the two tunnel client hostnames, so `api.anthropic.com`, which the setup component uses, still needs its own entry.